Suppose a person is a member of two organizations that use Claude, and only one of them has turned off Anthropic's emails about new features, tips, and occasional offers. That person no longer gets the emails. For anyone in multiple organizations, the messages end as soon as the change takes effect in any organization where they are a member. The Enterprise plan setting behind this outcome is "Email updates from Anthropic."